# Troubleshooting Guide: Zoom Video SDK Command Channel (Windows)

The command channel lets participants in a Zoom Video SDK session exchange custom messages. The Windows command channel example in the partner-built Zoom plugin, part of Anthropic's knowledge-work-plugins repository, lists three common problems with a cause and a fix for each.

| Symptom | Cause given by the example | Fix |
|---|---|---|
| Commands not received | Channel not connected | Wait for `onCommandChannelConnectResult(true)` |
| Error 8 (Too Frequent) | More than 60 messages/second | Add rate limiting |
| Unicode issues | Encoding mismatch | Use `std::wstring` consistently |

**If nothing arrives,** hold all sends until the delegate callback reports success:

```cpp
void onCommandChannelConnectResult(bool isSuccess) override {
    if (isSuccess) {
        // Now safe to send commands
    }
}
```

**If Error 8 appears,** the sender has gone past the channel's ceiling of 60 messages per second. The example's `RateLimitedSender` class enforces a gap of 17 milliseconds between sends, which is about 60 per second. Its `SendWithRateLimit` method checks `std::chrono::steady_clock`, and the core of it reads:

```cpp
static const int MIN_INTERVAL_MS = 17;  // ~60/sec

if (elapsed < MIN_INTERVAL_MS) {
    std::this_thread::sleep_for(
        std::chrono::milliseconds(MIN_INTERVAL_MS - elapsed));
}

m_lastSend = std::chrono::steady_clock::now();
return handler->SendToAll(cmd);
```

Here `elapsed` is the number of milliseconds since the previous send, `m_lastSend` records the time of that send, and `handler` is the example's `CommandHandler` wrapper, whose `SendToAll` broadcasts a command.

**If there are Unicode issues,** keep strings wide throughout, literals included:

```cpp
m_cmdChannel->sendCommand(user, L"message");  // Wide string literal
```